**Since deferred tools load on demand, I can leave their schemas out of my Claude API request and shrink the payload, correct?**

That won't work. With the tool search tool (Claude 4.5 and later models), `defer_loading: true` decides what goes into Claude's context window. It has no effect on what you send.

Every request must carry the complete definition of every tool in the `tools` array, deferred ones included. The API uses those definitions server-side for two jobs. It runs the search against them, and it expands `tool_reference` blocks, the pointers to discovered tools, into the full definitions that Claude sees.

The saving is in context: Claude starts with only the search tool and any non-deferred tools, while the request body still lists the whole catalog.